**Contributing to the Anthropic Terraform provider on an employer's behalf**

Someone who submits work on behalf of their employer may not be the only party with rights in it; the employer may hold rights too. For that situation, the contributing guide in anthropics/terraform-provider-anthropic gives the address opensource-cla@anthropic.com as the contact for making arrangements. The document the employer should sign is Anthropic's Corporate CLA, the employer's form of the Contributor License Agreement for the Anthropic Terraform provider.